**`allowed_roots` in brief**

`allowed_roots` (TypeScript: `allowedRoots`; Go: `AllowedRoots`) names extra directories that the file tools may reach on a self-hosted Claude Managed Agents (beta) worker. It is an option of `AgentToolContext`, the SDK's execution context for tool calls. The working directory is already reachable, and the listed directories add to it. Five tools follow the setting: `read`, `write`, `edit`, `glob` and `grep`. `bash` does not follow it, because the confinement is a guardrail for file tools and not a sandbox.